**Confirming that an eval can score both high and low**

Before trusting scores from a Claude app's eval, a developer can confirm that the runner and grader together award roughly 100% to something known to be right and roughly 0% to something known to be worthless. For the high end, push the reference answers or a must-pass input through end to end; this probe is called the oracle. For the low end, use an empty output or one constant answer, which is called the null.